**Q: Which commerce-builder skills deal with testing and with the back-office side?**

Testing belongs to `commerce-evals`, which holds rules for the case shape, the scorers, hostile fixtures, and the run pattern. The back-office side belongs to `commerce-merchant-operations`, which covers staged changes, guardrails, host approval, metrics from tool results, and marketplace scoping. In Anthropic's anthropics/commerce-agents repository, the merchant agent is the one staff use to run the back office, and every merchant write is staged until a person approves it. Both skills are among the six in commerce-builder, the repository's Claude Code plugin.